**The Claude-only grant for `ema_issuer:manage`**

The Claude-only grant restricts who can obtain `ema_issuer:manage`, the scope behind express admin setup in Enterprise Managed Auth for Claude connectors (Team and Enterprise plans). The authorization server issues it solely to the client registered for Claude or to `https://claude.ai/oauth/mcp-oauth-client-metadata`. If the server lists `private_key_jwt`, the `/confidential_client` form of that URL also qualifies. Client ID and redirect URI must each match in full, and the server never grants the scope unless it was requested.